**Q: Is there one beta header that switches on all the cache-friendly mid-conversation features in the Claude API?**

There isn't. Each way of changing a conversation without invalidating the prompt cache is gated separately:

| Change | Beta header |
|---|---|
| New instructions via `{"role": "system", "content": "..."}` | none needed |
| Adding or removing tools via `tool_addition` / `tool_removal` blocks | `mid-conversation-tool-changes-2026-07-01` or `inline-tools-2026-09-15` |
| Per-turn reminder via a system message with `clear_at: "next_user_message"` | `mid-conversation-system-clear-at-2026-08-21` |
| Effort change via an empty system message with `output_config` | `mid-conversation-output-config-2026-07-01` |

For tool changes, either of the two headers is enough. A header alone doesn't guarantee access, since the model must also support the feature. The effort form is listed for fewer models than the other three.